**Q: What hidden cost did HubSpot's Tim B. say Claude Cowork removed?**

The cost was context. Tim B., Principal AI Technical Specialist at HubSpot, named infrastructure as one obstacle to building polished internal resources but called context "the bigger hidden cost." Before using Claude Cowork, Tim B. had to upload documents manually and re-establish context in every session. With Cowork, which can reach local files directly, Tim B. said everything lives in one local folder for the entire build. The build in question was an internal AI enablement hub for HubSpot's blog team, and Tim B. described the change in Anthropic's Q&A with HubSpot leaders on how their teams use Cowork.